The developer behind a chemical supplier's internal research assistant has submitted the company's application to Anthropic and has shelved the project until she hears back. She also doesn't know how long the wait is or whether anyone needs more from her.

The Enterprise Frontier Safeguards (EFS, in beta) application's page in the Verification Portal answers both questions. It shows when to expect a decision, along with anything that she needs to answer or try again. Anthropic emails the decision. On Claude Platform on AWS or Claude Models on Google Cloud (Anthropic managed), that email might not arrive, so the portal needs checking too.

The waiting period has work in it. Because her company plans to accept the EFS terms, it should prepare for the program requirements now, since they can take time to meet.